**Why does the Helm shutdown of a Claude Enterprise MCP tunnel install have a wait in the middle?**

The uninstall should run only after the gateway pods are deleted. You scale the departing install to zero, wait up to 330 seconds for those pods to go, and `&&` lets `helm uninstall` run only if the wait succeeds:

```bash
kubectl -n mcp-tunnel scale deployment/mcp-tunnel --replicas=0
kubectl -n mcp-tunnel wait --for=delete pod --timeout=330s \
  -l app.kubernetes.io/instance=mcp-tunnel,app.kubernetes.io/component=gateway &&
  helm uninstall mcp-tunnel -n mcp-tunnel
```

Use the install's own cluster context, and its own name if that isn't `mcp-tunnel`. Should the wait time out, look for a stuck pod with `kubectl -n mcp-tunnel get pods` before you run the commands again. On Argo CD or `kubectl apply`, leave out `helm uninstall` and the `&&`.